**New to agents: my assistant wraps every internal service we own, but a typical question touches two or three. Can Claude pick them out itself?**

It can, with the tool search tool, one of the Claude API's server-side tools. Tool search lets Claude discover tools dynamically from a large library, so the full set of definitions need not be loaded into the context window. Your situation, many tools with only a few relevant to any given request, is the case it fits.

The schemas Claude discovers are appended to the request rather than swapped in, which preserves the prompt cache. If instead your application should dictate the tool set, say when a mode switches or a capability is revoked, the matching feature is mid-conversation tool changes, a beta for supported models.